**`claudeCode.*` settings after an uninstall**

The `claudeCode.*` settings are the entries for the Claude Code VS Code extension in your VS Code user settings, such as `claudeCode.initialPermissionMode`. Uninstalling the extension leaves them in place. To remove them, open the Command Palette (`Cmd+Shift+P` on Mac, `Ctrl+Shift+P` on Windows and Linux), run **Preferences: Open User Settings (JSON)**, and delete the `claudeCode.*` lines.